**First week with Claude Managed Agents, and parallel agents sound expensive. Can I watch the cost for a bit and add a limit once I see a number I dislike?**

Not on the same session. In Claude Managed Agents (beta), the spending cap is a session budget, and it has to be set when you create the session. An existing session can't have one added, so pick a figure up front. The amount is in cents.

The budget covers the session's spend, including dynamic workflow runs, the multi-agent jobs that the agent writes and starts itself. When the session reaches the budget, its runs pause. Raising the budget or removing it resumes the runs that the budget paused. Starting with a low cap and lifting it later therefore gives you the control you're describing.